Claude Sonnet 5 (`claude-sonnet-5`) has a context window of 1M tokens. On the synchronous Messages API, it can generate at most 128K output tokens in a response. The model takes two kinds of input, text and images, and its output is text. The 128K figure is the synchronous limit specifically; the Message Batches API has a separate, higher limit for Claude Sonnet 5 that is in beta.